**One set of vault credentials, many histories**

When a lead agent and its helpers run together in Claude Managed Agents (beta), they draw on the same vault credentials, operate in the same sandbox and see the same filesystem. What they do not hold in common is the conversation. Each agent's history lives in a context-isolated event stream that belongs to that agent, and the platform calls this stream a session thread.